**`isDeferred: false` on a Claude Code mod tool**

`isDeferred: false` is a field for `$.tool.register` that loads a Claude Code mod's tool in full upfront, so Claude considers it on every turn. It matters when MCP tool search defers the tool: in that state Claude sees the tool's name but not its description until it searches for it. The field requires Claude Code v2.1.293 or later, and earlier versions ignore it. A JavaScript registration in `session.start`:

```javascript
await $.tool.register({
  name: 'ticket',
  description: 'Look up a ticket by its id and return its title and status',
  inputSchema: { type: 'object', properties: { id: { type: 'string' } }, required: ['id'] },
  isDeferred: false,
})
```